**Checks before adding a self-pacing allowance**

A real estate platform writes listing research with several Claude models through the Claude API, using one shared request helper that waits for complete, non-streamed responses. The developer plans to add a per-job token allowance to that helper so every model economizes on its own.

Task budgets provide this: the model sees the budget and paces itself, as advice and not as a hard stop. Three conditions affect the plan. The feature is in beta. It has a streaming requirement, which matters for a helper built around non-streamed calls. And it is not available on every current Claude model.

Model availability should be checked before wiring anything in. The developer lists the models that the helper serves, confirms which of them support task budgets, and looks up the parameter shape and streaming requirement. The budget then goes only on supported models, set once on each job's first request.